If your code already calls the Compliance API, its authentication carries over unchanged to the Access Transparency transparency log (beta), provided that the Compliance API is enabled for the organization. Each request, such as this curl call for the keys that verify checkpoints, supplies a version in `anthropic-version` and puts the Compliance Access Key in `x-api-key`:

```bash
curl --fail-with-body -sS \
  -H "anthropic-version: 2026-10-21" \
  -H "x-api-key: $ANTHROPIC_COMPLIANCE_ACCESS_KEY" \
  "https://api.anthropic.com/v1/compliance/transparency_log/keys"
```